**No `slch_` ID for a freshly created Slack channel**

*Q: Made a channel in Slack, filtered `client.beta.organization.claude_tag.slack_channels.list` by its IDs in Python, got an empty list. I figured every Slack channel has a Claude Tag ID automatically?*

Not necessarily. When the list comes back empty, set up the channel through the Claude Tag API, which gives it the `slch_` ID that update requests need. One check comes earlier if your organization runs a Slack Enterprise Grid: look for the channel under the Grid's ID first, and set it up only if it isn't found there either. Once you have the ID, store it for later updates. The Claude Tag API is a beta feature available to Claude Enterprise organizations only.